An agent loop's environment "should never hold a credential worth stealing." Jason Clinton, Anthropic's Deputy CISO, names this as a principle the company keeps constant, aimed at separating an agent's working environment from production credentials. One way of meeting it routes connector calls through a reverse proxy that adds the real credentials, leaving authorization tokens outside the sandbox. With the loop placed in a temporary, isolated sandbox on infrastructure Anthropic manages, this is how remote sessions work in Claude Cowork.